Level 4 is the maximum depth of the Zoom Windows Meeting SDK's singleton tree, and only two branches reach it, according to the singleton hierarchy guide in the partner-built Zoom plugin (Anthropic's knowledge-work-plugins repository). The breakout room branch starts at `IMeetingService`, passes through `IMeetingBOController` and `IBOCreator`, and finishes at `IBatchCreateBOHelper`. The second branch starts at `IAuthService`, passes through `INotificationServiceHelper` and `IPresenceHelper`, and finishes at `IBatchRequestContactHelper`.